**`'maxRetries'`: an array key, with a default of 2**

`'maxRetries'` sets the retry count in the Claude API PHP SDK, and it is written as a key inside the `requestOptions:` array. Left unset, it is 2. `new Client()` doesn't offer `maxRetries:` as a named argument, and it has no `timeout:` argument either. The array can be given once when the client is built, as below, or attached to a single request on `create()` and the other methods.

```php
use Anthropic\Client;

$client = new Client(requestOptions: ['maxRetries' => 4]);
```